After saving an edit, Farah's dashboard for a property management agent should show the refreshed title and explanation of its memory container. She wonders whether the save call gives back enough to redraw the screen.

It does. The beta Update a Memory Store endpoint of Claude Managed Agents on Amazon Bedrock, `POST /anthropic/v1/memory_stores/{memory_store_id}`, returns a `BetaManagedAgentsBedrockMemoryStore` object, which represents the store itself. An example 200 response contains `id`, `archived_at`, `backend`, `created_at`, `created_by`, `description`, `metadata`, `name`, `resource_arn`, `type` and `updated_at`, with `type` set to `"memory_store"`. Part of it looks like this:

```json
{
  "id": "memstore_01Wf3kQ8tZxB2mVr7HcJ4aNd",
  "description": "Per-user preferences and project context.",
  "name": "User Preferences",
  "type": "memory_store",
  "updated_at": "2026-03-15T10:00:00Z"
}
```

Farah reads `name`, `description` and `updated_at` from the reply and displays them.